**Tying call themes back to accounts**

Themes drawn from customer calls can be linked to the accounts they came from when Claude Cowork is able to read call notes logged to each opportunity. That access comes from the Salesforce connector. Like the Google Drive connector, it is set up in Cowork by navigating to Customize → Connectors, and permissions and access stay under the user's control.